# Worked Example: Building a Tunnel Inventory with Terraform

**Problem.** An engineer using the public beta Anthropic Terraform provider (`anthropics/anthropic`) wants one output that shows, for each tunnel, its hostname, when it was created and whether it has been archived.

**Choosing the attributes.** The `anthropic_beta_tunnels` data source gives every entry in its `items` list five read-only strings: `id`, `display_name`, `domain`, `created_at` and `archived_at`. The inventory uses `id` as the key and keeps three of the others.

**Choosing the size.** An inventory should be complete, so no cap is wanted. The `max_items` argument limits how many items are fetched, but a value of 0 fetches them all, exactly as omitting the argument does. The engineer writes 0 to make the intent visible.

```hcl
data "anthropic_beta_tunnels" "inventory" {
  include_archived = true
  max_items        = 0
}

output "tunnel_inventory" {
  value = {
    for t in data.anthropic_beta_tunnels.inventory.items : t.id => {
      domain   = t.domain
      created  = t.created_at
      archived = t.archived_at != null
    }
  }
}
```

**Reading the result.** The `created` field holds an RFC 3339 datetime string marking the tunnel's creation. The `archived` field works because `archived_at` is null for a tunnel that is not archived and is an RFC 3339 datetime string for one that is. The `domain` field is the hostname Anthropic assigned to the tunnel. It tells the engineer which MCP (Model Context Protocol) server URLs a tunnel's routing rule covers, namely those whose host is a subdomain of that value.

**Variation.** Changing `max_items` to 10 would fetch at most ten items, and the output might then be a partial inventory.